"We had thousands of failed requests last week" is how a fitness-coaching app's backend lead describes the damage from history edits on Claude Opus 5.5. That count overstates it. Under preserved thinking, where the Claude API checks each replayed `thinking` block against the conversation that produced it, one edit invalidates every later block, and the same stale block fails again on each request that replays it.

A preserved-thinking migration therefore takes its baseline per conversation, on a measured slice of traffic, and records three numbers:

- the share of conversations with a break;
- the first-break turn, given as median and range;
- the replayed-thinking coverage of the slice, meaning how much of it actually sent thinking back.

The lead repeats the measurement after each fix, because whether a conversation broke, and at which turn, shows if the fix worked.